Window polling, which queries the Compliance API Activity Feed on Claude Platform for periods bounded by `created_at.gte` and `created_at.lt`, is the pattern to pick under three conditions. The pipeline runs on a fixed schedule, the team prefers stateless workers, and replaying or overlapping windows can be tolerated. When these hold, it fits better than cursor-driven incremental reads, which need a cursor persisted between runs.